# Worked example: the trace of one Claude Messages API request

An application opens its own OpenTelemetry span, `handle-question`, and calls the Messages API through the Anthropic SDK while that span is current. In this request the API runs the web search server tool once and performs one compaction.

```text
handle-question                      (application)
└─ anthropic.messages.create         (SDK, CLIENT)
   └─ anthropic.messages.create      (API, SERVER)
      ├─ anthropic.model_request spans
      ├─ one tool span for the web search
      └─ anthropic.compaction
```

**Why the name appears twice.** The SDK emits `anthropic.messages.create` with kind `CLIENT` for each Messages request, streamed or not. The Claude API emits a span of the same name with kind `SERVER` for each `POST /v1/messages` request that it authenticates. Had a fallback model served the request, the API would still emit one span.

**How the levels link.** The SDK span takes the current application span as its parent, and would have no parent if none were current. Its child is the API span. The API span's parent is the span in the request's `traceparent` header, which is the SDK span here. A request without that header produces an API span with no parent.

**What sits under the API span.** It holds the `anthropic.model_request` spans, a tool span for each use of a server tool or MCP connector tool that the API runs, and one `anthropic.compaction` span per compaction. MCP client spans also attach here, except those for tool calls.

**What to read.** Both `anthropic.messages.create` spans have the request span attributes, such as `anthropic.request.id`, and the token usage attributes. The SDK span adds the attributes of every SDK span for a request.